Where does connector text end up when Claude hands it over in a file and it never appears in the conversation itself? In organizations where Claude can do this, a Claude Enterprise reviewer searching a Compliance API remote session transcript should cover both sides of each tool call, the input and the result. Transcripts of local sessions, which run on a user's machine, offer no equivalent. In a remote transcript, the text normally turns up in additional `text` entries that close the `tool_result` block.